For Claude to read a member's Teams chats, the relevant permission is `Chat.Read`; for that member's online meetings, it is `OnlineMeetings.Read`. Documents in OneDrive and SharePoint fall under `Files.Read.All`, and SharePoint site content and its files under `Sites.Read.All`, in both cases limited to what the signed-in member can open. These four Microsoft Graph delegated permissions are pre-selected under **Access** on the Claude for Government card for Claude Desktop's Microsoft 365 connector.